**`output_tokens_details.thinking_tokens` inside `usage` (Claude API)**

`thinking_tokens` sits under `output_tokens_details` in the `usage` object of a Claude API response and gives the share of output tokens spent on thinking. It is the figure to compare before and after when costs rise following a model switch. The fix that goes with it is lower effort. In Python, the value is read from a response like this:

```python
spent = response.usage.output_tokens_details.thinking_tokens
```